**Q: Do I have to disable the chat input while a long tool runs? I've always locked it until the tool result went back to Claude.**

Not with async tools on the Claude Messages API. You answer the slow call immediately with a `tool_result` whose `status` is `"running"` and send the outcome later, so the conversation with the user isn't blocked. While the tool runs, Claude can tell the user what's happening, for example "The tests are running.", and it can answer the user's next message. It can also call your other tools.

Your application still runs the job and delivers its final `tool_result` when it's ready. Declare the wait tool in `tools` as well, and reserve this pattern for custom tools that take minutes.